A work item can be redelivered while an earlier run is still starting a worker, and without protection the second run could replace that sandbox. The NVIDIA OpenShell demo for Claude Managed Agents in anthropics/claude-quickstarts guards against this whenever an `ON_WORK_HOOK` policy program is deciding. Such hooks also bring settings with the defaults `60s` (`SANDBOX_MAX_IDLE`), `shs-openshell` (`SANDBOX_APP_LABEL`) and `ANTHROPIC_BASE_URL` (`SANDBOX_BASE_URL`, the API address as seen from the sandbox). The guard itself is a lock per session, which `on-work.sh` takes with `flock` under `ON_WORK_LOCK_DIR`.